**What kotlin-lsp lets Claude Code do**

The kotlin-lsp plugin, Anthropic's Kotlin language server plugin for Claude Code, makes four features available in Kotlin files: go-to-definition, find references, hover information, and diagnostics. Two conditions apply. The plugin has to be enabled, and the executable named `kotlin-lsp` has to be on the user's `PATH`. With both in place, Claude Code can use all four features.